**Which keys have to sign an Access Transparency log checkpoint? Whatever the API lists in the key set?**

The key set does not decide this. For the transparency log (beta), the required keys are those that Anthropic's Published key fingerprints table shows as signing on the date you fetched the checkpoint (the log's signed statement of its contents), regardless of what the Compliance API's key set holds.

Three adjustments apply:

- Omit any key whose algorithm your verifier does not support.
- Before February 12, 2027, omit the ML-DSA-65 key as well.
- On the switch date of a planned rotation, require either the old ECDSA key or the new one, whichever the checkpoint names.